Two hundred lines of averaging and pricing code have crept into the eval runner for a Claude-based wine pairing assistant, and its author dreads adding more. In the `/claude-api hillclimb` workflow, which improves an app through repeated eval rounds, that arithmetic belongs elsewhere. The runner records raw per-case data in `results.jsonl`:

```json
{ "prompt_id": "case_17", "rep": 0, "grade": {"pass": 1},
  "model": "claude-opus-5-6",
  "usage": {"input_tokens": 1200, "output_tokens": 480} }
```

The report builder then recomputes aggregate stats from those rows and derives `trajectory/scores.tsv`, the grid of per-case scores by round. The full report viewer also derives `cost_usd` from each row's `model` and `usage`, so the runner computes no cost at all. When the full viewer is not on disk, `cost_usd` is worked out per row at reporting time, still outside the runner.